How a side panel conversation ran decides where a Claude Enterprise organization finds it in the Compliance API. A chat in the unified Claude experience is on the chat endpoints, and a Cowork session in the cloud is on the remote session endpoints with `product_surface` `cowork_remote`. Anything run on the user's machine, in the classic side panel or from a scheduled shortcut, is on the local session endpoints with `claude_in_chrome`. More than one kind can coexist, so an export of the Claude in Chrome browser extension should cover each.